**Console or API for the EFS workspace? I have no preference, so tell me when the choice gets made for me.**

Both routes can create an Enterprise Frontier Safeguards (EFS) workspace on Claude Platform, and two situations send you to the Claude Console. The first you know in advance: you need approval of one user profile that covers your whole application. The Console can request that approval, so create the workspace there. The second shows up when you try: the Admin API request comes back with `baa_confirmation_required`. In that case, create the workspace in the Console instead. If neither applies to you, the Admin API route is open.